**Blocked again after editing a message in Claude**

Suppose a user on an individual or Team plan has a response stopped over an image, edits the message, tries again and is blocked once more. The problem may lie with an image from earlier in the conversation, so opening a new chat that leaves that image out is worth trying. This situation comes from Claude's automated image checks, which are used with Claude Opus 5.6 and Claude Sonnet 5.6 and can make mistakes.